Ingrid maintains an SDK for the Model Context Protocol (MCP), and over two years her repository has collected home-grown issue tags such as "cant-reproduce", "stale?" and "starter task". A co-maintainer who also helps on another MCP SDK keeps confusing the two repositories' vocabularies.

The MCP SDK tier rules settle the vocabulary. SDK repositories must use a fixed set of issue triage labels, and for an issue's status there are five names, spelled exactly the same in every repository:

- `needs confirmation`
- `needs repro`
- `ready for work`
- `good first issue`
- `help wanted`

Each issue gets one of these five, not several. Ingrid replaces her own tags with the exact names, including the spaces and lowercase letters, and picks a single status for each open issue.